At $1.09 USD a run, the long version of Anthropic's triage agent on Claude Sonnet 5 had already banked the gains of prompt caching, image resizing and tool search. Further reductions were tested on August 19, 2026, by switching on one context-management technique at a time and averaging three runs. One technique moved the bill up 4%, inside the under-10% band regarded as no change; that was context editing. Two moved it down clearly, by 32% and by 39%, and those were compaction and the prune respectively.